**Adding a tool to a JavaScript MCP server for Claude**

Giving Claude a new function to call from an MCP server means supplying a name, some metadata and the code to run. The metadata is a `title`, a `description` and an `inputSchema` listing the inputs. With the MCP TypeScript SDK, in TypeScript or plain JavaScript, one method on the `McpServer` instance accepts all of it: `registerTool`.

```js
server.registerTool(name, { title, description, inputSchema }, handler);
```

In Claude's quickstart the name is `'roll_dice'`, the title is `'Roll dice'`, and the handler is an async function that receives `{ sides, count }`.